**Our finance team wants a line item for "refusal fees" on Claude Platform. What rate should I give them?**

There is no such rate to give. A refusal, meaning a request that a Claude model declines, carries no charge of its own, and neither does fallback, which is retrying that request on another model. Some refusals are billed and some are not. When one is billed, it costs what any other request costs, at the model prices of the model that ran it. A billed refusal from Claude Opus 5.5, for example, is priced as ordinary Claude Opus 5.5 usage. These billing rules apply on every platform, so your finance team can use the same logic wherever you call Claude.